Helm's release-history Secrets can hold an MCP tunnel's federation rule ID and organization ID without risk, because those `api.wif.*` values in Anthropic's chart only identify things and are not secrets. MCP tunnels are a Claude Platform research preview. Protection belongs on the tunnel token and TLS private keys, so apply the organization's usual Kubernetes Secret practices to the release namespace. With programmatic access, the setup component stores those credentials in the Secret named `mcp-tunnel`.